Three subscription tiers of a screenwriting feedback service map to three Claude families: Haiku for the basic plan, Sonnet for standard and Opus for premium. The team wants a "why this note" view on every tier and needs to know which version 5 model IDs allow it.

The view calls for streaming thinking summaries on Claude Platform, which shows a summary of Claude's thinking and then the answer. Among version 5 Opus, Sonnet and Haiku models, seven support it:

| Family | Supported IDs |
|---|---|
| Haiku | `claude-haiku-5-5` |
| Sonnet | `claude-sonnet-5`, `claude-sonnet-5-5`, `claude-sonnet-5-6` |
| Opus | `claude-opus-5`, `claude-opus-5-5`, `claude-opus-5-6` |

All three tiers are covered. Timing deserves attention on Claude Sonnet 5.6 and Claude Opus 5.6, where the summary arrives after reasoning ends. Thinking titles can show status during that pause.